The Zoom Plugin for Claude bundles three connectors, each an MCP server that gives Claude live tool access. They are named `zoom-mcp`, `zoom-docs-mcp`, and `zoom-whiteboard-mcp`, and the plugin defines them in its `.mcp.json` file. The first handles meetings, recordings, summaries, and meeting assets, the second handles Zoom Docs, and the third handles Whiteboard workflows.